"The parent domain is already on the list," argues the developer of a game modding helper. The environment permits `example.com`, the fetch tool is limited to `docs.example.com`, and session creation still fails with a 400 error.

Two matching rules are at work in Claude Managed Agents (beta header `managed-agents-2026-04-01`). An entry in a web tool's domain list, such as `allowed_domains` on `web_fetch`, includes its subdomains. An entry in `allowed_hosts`, the host list of a cloud environment with `limited` networking, matches exactly one host unless it begins with `*.`.

For the tool entry `docs.example.com`, that gives these outcomes:

- `allowed_hosts` of `["example.com"]` does not cover it.
- `["docs.example.com"]` covers it by exact match.
- `["*.example.com"]` covers it through the wildcard.

Either of the last two values lets the tool entry sit within `allowed_hosts`.